**How to set a tag on a Claude project with curl**

These steps use Update Project Tags, part of the Admin API for project tags, which is in beta for eligible Claude Enterprise organizations.

1. **Get the right credential.** The endpoint accepts an organization-level Admin API key that has the `write:project_tags` scope. The command below reads it from `ANTHROPIC_API_KEY`.

2. **Have the project's ID ready.** It goes in the URL as the `claude_project_id` path parameter. Pass it through unchanged as an opaque string, without parsing it. The project tags endpoints don't list projects, so the ID must come from somewhere else.

3. **Add the beta header.** Raw HTTP calls need `anthropic-beta: ce-project-tags-2026-10-09` on every request. The SDKs and the `ant` CLI add it for you, but curl doesn't.

4. **Send the change.** Here the tag key `foo` receives the value `x`:

```bash
curl https://api.anthropic.com/v1/organizations/apps/projects/$CLAUDE_PROJECT_ID/tags \
    -H 'Content-Type: application/json' \
    -H 'anthropic-version: 2026-10-21' \
    -H 'anthropic-beta: ce-project-tags-2026-10-09' \
    -H "Authorization: Bearer $ANTHROPIC_API_KEY" \
    -d '{
          "tags": {
            "foo": "x"
          }
        }'
```

5. **Read the response.** Success is HTTP 200 with a `BetaProjectTags` object, which holds the project's tags in this shape:

```json
{
  "claude_project_id": "claude_project_id",
  "tags": {
    "foo": "string"
  },
  "type": "project_tags"
}
```

If the call returns `404`, check step 3 first. A request that lacks the beta header gets `404`, and so does a request from an organization that doesn't have access to project tags.